To learn when a self-hosted environment work item most recently had a heartbeat recorded, read the `BetaSelfHostedWorkHeartbeatResponse` object returned by the Claude API's beta Record Heartbeat endpoint. The time is given as a timestamp string in RFC 3339 format. An empty string in its place indicates that the work item has no recorded heartbeat, so code that parses the value should handle that case. The field that carries either form is `last_heartbeat`.